Work with an editor, a printer, a contractor or a co-writer can be examined for the 4D Framework's inner and outer loops, and so can work with an AI system. A learner may choose a human collaboration, an AI one, or one of each. Doing this with a personal example is the task of "Now find your own loops", Part II of the exercises in "The 4D Framework" lesson of AI Fluency for Creative Work on Claude Academy.